`This session is still open somewhere else` is a message that the Claude Code VS Code extension shows in place of the prompt box. It means that another Claude Code process has the same conversation open. The **Open here anyway** button lets you proceed, but using one conversation in two places can mix up its messages. Confirm that the other process has ended before you click it.